**Q: Which account owns the OAuth app for signing in with Claude? The feature sounds like a claude.ai thing.**

The app lives in a Claude Console organization, and a claude.ai organization can't hold it. Two conditions apply. The Console organization must be on the first-party Claude API (`api.anthropic.com`), and you need the Admin role in it. If your team uses Claude only through a cloud platform, create a separate organization on the Claude API for the app. Once those are in place, an Admin creates the app from the OAuth apps page in the Console. Signing in with Claude is a Beta Service: prerelease software whose endpoints, parameters, and behavior can change.